A translator is tidying up after a finished book. He wants to remove the project but keep two conversations about terminology, and he fears they'll disappear at once because their last messages are older than the 60 days his organization allows for idle chats.

They won't. In Claude Desktop on third-party (3P) 20.10192.0 or later, when a user takes a chat or task out of its project, or deletes the project, a new retention period for automatic deletion starts for that chat or task. The period comes from `chatSessionRetentionDays` for a chat and from `taskSessionRetentionDays` for a task.

His two chats get a fresh 60 days whether he moves them out first or deletes the project. After that they're deleted if they stay idle for the period. Pinning them doesn't exempt them, while sending a message or opening one counts as activity.